**Q: Could someone give me the big picture of Claude Managed Agents? I keep seeing terms and can't tell what order things happen in.**

Four concepts make up Claude Managed Agents (beta). The agent defines the model, system prompt, tools, MCP servers and skills. The environment configures where sessions run. A session is a running agent instance doing a specific task. Events are the messages passed between your application and the agent.

The workflow follows that order:

1. Create an agent.
2. Create an environment.
3. Start a session that references both.
4. Send events and stream the responses.
5. Steer the agent with more user events, or interrupt it, as needed.